Three build paths are available on Claude Platform: the Messages API, the Claude Agent SDK, and Claude Managed Agents. What separates them is the balance between the control a developer keeps and the share of implementation that goes to Anthropic. Control is highest with the Messages API, offloading is highest with Claude Managed Agents, and the Claude Agent SDK occupies the position between the two.